Sometimes the goal is more fluent text in the target language, for instance in Korean onboarding messages for a mobile app. Naming Korean as the output language improves reliability, while fluency has a separate prompting technique on Claude Platform. The developer adds a line asking Claude to use "idiomatic speech as if it were a native speaker," the wording Anthropic suggests for enhanced fluency.